User prompts, assistant responses, and tool calls with their results are what the Claude Compliance API returns for a single remote session's transcript. Two things are left out of it: images and thinking blocks. A remote session here is a Cowork session run in a cloud environment that Anthropic manages. To get the transcript, a caller supplies the session's `claude_remote_session_id` to the "Retrieve remote session messages" endpoint:

```
GET /v1/compliance/apps/sessions/remote/{claude_remote_session_id}/messages
```